**Q: Round-0 diagnostic results: do they pick the starting cell?**

No. In a Claude cost-reduction search over model tier × effort, the round-0 diagnostic (output-token share, turns per task and effort sensitivity, gathered before the grid spends anything) controls one thing: where repeat runs are spent. An output-heavy, multi-turn, effort-sensitive workload gets its repeats near the top tiers' low-effort cells, while an input-heavy, single-shot, effort-flat one gets them in the bottom rows. Either way the staircase walk, which steps down a tier on a pass and right to more effort on a fail, enters at the highest cost-plausible new-generation tier at low effort.